The MIT-CMU License (HPND), reproduced for Pillow 11.3.0 in the THIRD_PARTY_NOTICES.md file of Anthropic's anthropics/skills repository, grants permission to use, copy, modify and distribute the software and its documentation for any purpose and without fee. That grant carries three conditions. The copyright notice must appear in all copies. Supporting documentation must carry both the copyright notice and the permission notice. Finally, the name of Secret Labs AB or the author may not be used in advertising or publicity about distribution of the software without specific, written prior permission.